A presentation specialist who supports coverage bankers gets two requests on the same morning. One banker wants a tightly packed profile of a company for a pitch book. Another has an empty deck template and a set of numbers that must go into it.

The Investment Banking Plugin, from Anthropic's `anthropics/financial-services` repository, has two skills in its Presentations category, and each matches one request.

The **strip-profile** skill creates information-dense company profiles for pitch books, so it fits the first banker. The plugin also has a slash command, `/one-pager [company]`, that produces a one-page strip profile. The **pitch-deck** skill populates pitch deck templates with data, so it fits the second banker, whose template already exists and needs filling. The specialist returns both files to the bankers to check, in line with the repository's statement that every output is staged for human sign-off.